**How Anthropic's commercial products use location data**

Anthropic's commercial products, such as Claude for Work and the Anthropic API, use location data for two separate purposes. The first is optional collection that enhances product features like web search, and it can be disabled. The second is mandatory collection for security and anti-abuse, which cannot be toggled off.

The optional use comes into play when a member of a team or organization uses a feature that benefits from knowing where they are. Asking Claude to find local results through web search is the typical case. Claude may then use the member's IP address to determine a coarse-grained location, meaning an approximate one at the level of a city or region.

The mandatory use works at a broader level and draws on more inputs. Anthropic infers coarse-grained location at the country/region level from IP address and other signals. It does so to ensure that usage of Claude complies with its terms, to prevent abuse, and to show users the features available in their region. Anthropic considers this use necessary to protect its users and its business, which is why no setting turns it off.

Neither purpose involves precise location. Anthropic currently does not collect precise location data from its users, such as location inferred from GPS, Wifi or Bluetooth.